The organization default model for Claude Code, which Claude Enterprise admins set in the claude.ai admin console (v2.1.196 or later), reaches only sessions authenticated with the Anthropic API. Anywhere else, including LLM gateway deployments, the `model` key in managed settings sets the starting model instead. This example starts sessions on Sonnet 5:

```json
{
  "model": "claude-sonnet-5"
}
```